**Persistent files on any Claude model, with ZDR and HIPAA eligibility**

Zero data retention (ZDR) eligibility and HIPAA readiness eligibility both extend to `/v1/messages` requests that give Claude cross-conversation file storage; for ZDR, restrictions apply to Covered Models. Model choice does not limit access, because all models support the feature, `claude-opus-5-6` and `claude-haiku-4-5-20251001` among them. The feature is the memory tool, a stable part of the Claude API. Its files are kept on the client side, in your own infrastructure, where retention of that data is under your control.